# Reference card: five async tool errors and where to look in the request

Each message below is part of a 400 `invalid_request_error` from the Claude Messages API, returned before Claude is called. A request uses async tools if it has the wait tool (always named `wait`), a running result (`status: "running"`), or a late result (one that follows an earlier result of the same call).

| Message fragment | Where to look | Cause | Fix |
|---|---|---|---|
| `Tool names must be unique` | `tools` | Two tools share a name, such as the wait tool and a custom `wait` | Rename the custom tool and its earlier calls in `messages` |
| `uses async tools, which that model does not support` | `fallbacks` | A fallback model lacks support for async tools | Remove or replace each such model; omit `fallbacks` if none is left |
| `not available for HIPAA-configured organizations` | The organization | HIPAA readiness is enabled, which makes async tools unavailable | Turn the async calls into ordinary calls and remove the wait tool from `tools` |
| `` `compaction` cannot be used with a running or late `tool_result` `` | The `compaction` parameter | Compaction on demand was requested while `messages` hold a running or late result | Leave the parameter out |
| `only when the call's tool is a custom tool that the request defines` | The running result named in the path | The call's tool isn't defined as a custom tool in the request | Restore a removed definition; for a non-custom tool, send one final result instead |

The last two rows depend on conversation history. The `compaction` restriction holds even after every call has ended. The custom tool requirement lasts as long as the running result is in `messages`, so the path can name an old result in a request that sends no new one.